A speed-up that works in one Claude project may be out of reach in another, for two reasons. First, platforms differ in what they make available. Second, a project built on a framework such as Managed Agents or the Agent SDK has many of the relevant choices made by the framework, leaving only a portion to its own code. Checking both the platform and the framework shows which latency levers the application can actually pull.